Two models sit behind a greeting-card verse generator: Claude Haiku 5.5 for free users and Claude Sonnet 5.5 for subscribers. The developer wants both to write straight away, without reasoning first, and needs to know exactly what to put in each Claude API request.

Turning thinking off takes a `thinking` object that holds a type and nothing more. Claude Haiku 5.5, like Claude Opus 5, takes this form:

```json
"thinking": {"type": "disabled"}
```

Claude Sonnet 5.5 takes a different value in place of `"disabled"`, and it is the only model that accepts it:

```json
"thinking": {"type": "between_tools"}
```

Adding `display`, `budget_tokens` or `block_binding` to either object produces a 400 `invalid_request_error`. On these three models, effort must also stay at `high` or lower. With `"between_tools"`, notes that Claude Sonnet 5.5 writes between tool calls still arrive as `thinking` blocks, which go back unchanged with the rest of the turn.